During a design review, a security analyst asks to see the list of rules that says which outbound requests an automated workload may make. The team points him at the proxy that the traffic flows through, but he finds no rules inside it.

There are none to find, because the proxy is `srt-proxy`, the standalone HTTP proxy of Anthropic's Sandbox Runtime (srt), and it holds no policy of its own. Every request it would forward is first decided by a separate process called the decider. The embedding host, meaning the program that starts the proxy and runs the workload elsewhere, also runs the decider. A request goes out only when the decider allows it. To review the policy, the analyst should therefore examine the decider that the team's host runs, since that process makes each decision.